The strategy director of a logistics software company suspects that a rival is preparing something new, yet the rival's newsroom has been quiet for months. He asks whether any public material could hint at its direction.

According to the `competitive-brief` skill in the Marketing plugin of Anthropic's `knowledge-work-plugins` repository, job postings can. The skill treats a competitor's postings as hiring signals that reveal its strategic priorities and direction, and gives the example of hiring for a new product line or market. If the rival is advertising roles tied to a market it does not yet serve, that is the kind of signal meant. The skill lists job postings among primary sources, which come directly from the competitor. It marks them as an optional step in the web research, and it also names them as something to set ongoing alerts for.